**Q: My router sometimes hands a conversation from Claude Sonnet 5.6 to another model. Should I strip the thinking blocks first so I don't pay for them?**

Leave them in. Thinking blocks are the content blocks that carry the model's reasoning, and the Claude API sorts them out for you. Whenever a router, a rollback or a fallback shifts a conversation onto Claude Sonnet 5.6 or away from it, continue to send the complete history. The API removes any thinking blocks that the receiving model is unable to read, and those dropped blocks aren't billed. Keeping the history whole also helps if the conversation comes back, because Claude Sonnet 5.6 can read its own blocks again.